A team running several Claude Managed Agents agents logs each session by hand to estimate which agent costs the most and where its sessions ran.

The Claude API's beta Get Cost By Dimension endpoint answers those questions directly with three filters and three matching breakouts:

- `agent_ids[]` selects sessions of specific agents; `group_by[]=agent_id` gives per-agent values.
- `deployment_ids[]` selects sessions that specific deployments started; `group_by[]=deployment_id` gives per-deployment values.
- `environment_ids[]` selects sessions that ran in specific environments; `group_by[]=environment_id` gives per-environment values.

```
GET /v1/organizations/analytics/cost?starting_at=2026-05-01T00:00:00Z&group_by[]=agent_id&group_by[]=environment_id
```

This request returns one row for each agent and environment combination that has cost in the range. Once the expensive agent is known, the team can put its ID in `agent_ids[]` and group by `deployment_id`.